Passing configuration to Zoom Phone Smart Embed, Zoom's phone interface embedded in an iframe, is done with a posted message. The host page sends `{ type: 'zp-init-config', data: config }` to the iframe's `contentWindow`, targeting the origin `https://applications.zoom.us`. In the Smart Embed bridge example from the Zoom plugin's phone skill (anthropics/knowledge-work-plugins), this initialization step is wrapped in a function named `initSmartEmbed(config)`.

```javascript
iframe?.contentWindow?.postMessage({
  type: 'zp-init-config',
  data: config,
}, ZOOM_ORIGIN);
```